**Claude can't find an old conversation after a migration**

On his first morning in his lab's Claude Team organization, Henrik, a chemist, asks Claude to look up what they discussed in spring about a solvent swap. Claude turns up only part of it, and he worries that the move from his personal account dropped those chats.

A missed result at this stage doesn't mean the chats are gone. After a personal Claude account migrates to a Team or Enterprise organization, Claude rebuilds its search index the first time it searches past chats in the new organization. It might not find everything at first.

If chats still seem to be missing, Henrik should sign out, sign back in, and search again. When he remembers what a chat was called, he can also search by chat title, which works right away after a migration.